During live language classes, a tutor wants to post vocabulary to the whole group, send a quiet correction to one learner, and take back a message with a typo. Rafael, who maintains the school's Windows app, has to wire up all three actions.

The Zoom Video SDK for Windows covers them through `IZoomVideoSDKChatHelper`, obtained from `getChatHelper()`. As the Zoom plugin's Windows API reference describes it (the plugin is partner-built and lives in anthropics/knowledge-work-plugins), `sendChatToAll(message)` broadcasts to everyone and `sendChatToUser(user, message)` sends a private message to one participant. To remove a message, `deleteChatMessage(msgId)` deletes it by ID. These three return `ZoomVideoSDKErrors`.

A fourth method, `canChatMessageBeDeleted(msgId)`, returns a `bool` that reports delete permission. Rafael can check it first and show the tutor's delete button only on messages where it returns true.